The operator briefing is a realm setup step when Keycloak accepts workload authorization grants from a self-hosted Claude Managed Agents deployment. The Keycloak administrator has the deployment's operator list, for that realm, only the full URL of the one MCP server that the realm serves. No other server may sit under the path of that URL.